A user who says "don't do X" or "actually I meant Y" is expressing a preference, and the Claude Cookbook's session memory prompt treats such remarks as learned preferences that must be copied word for word into the conversation summary. The same part of the summary holds the problems that came up, how each was resolved, and the failed approaches, which are written down to keep them from being retried. In the Python recipe "Session memory compaction", this part carries the heading Errors & Corrections.